In a model-railway kit catalog, the scale "1:87" keeps being saved as "1", and a stray column called "Note" has appeared. The catalog prompts `claude-opus-5-6` for one "field: value" line per attribute, using the Claude API's citations feature so that each value points to its passage.

Both bugs sit in the step that turns response lines into fields. Lines without a colon should be skipped. The rest are split at the first colon only, with spaces trimmed from name and value. Any line whose name isn't a requested field, such as a closing note, is dropped. In Python, where `lines` holds the line strings already rebuilt from the response's text blocks:

```python
wanted = {"scale", "gauge"}
record = {}
for line in lines:
    if ":" not in line:
        continue
    name, value = line.split(":", 1)
    if name.strip() in wanted:
        record[name.strip()] = value.strip()
```

The line "scale: 1:87" now yields `1:87`, and the note is ignored.